**Q: Subtotal: For Brands has tools for creating and deleting things too, not only lookups. Correct?**

Correct. The tool list of the Subtotal: For Brands plugin for Claude has four create tools: `create_flow`, `create_link_token`, `create_product_group` and `create_webhook`. It has three delete tools: `delete_product_group`, `delete_simulated_connection` and `delete_webhook`. Two more round out the group, `disconnect_connection` and `invite_team_member`. The plugin's stated abilities include managing product groups, Link tokens, webhooks, flows and team invites, and disconnecting a connection. In this plugin, tools that change the account are marked as write actions, and those that remove or overwrite something are marked as destructive.